Worried that a chess club's tournament agent will sit waiting forever, a volunteer developer adds a branch to his Python client: whenever a request to erase a player's rating is refused, the code replies with a made-up "not permitted" output.

That branch can be removed. In Claude Managed Agents, each `agent.custom_tool_use` event, a call to a tool the client would run, carries an `evaluated_permission`. When the value is deny, the server answers the call itself. The client does nothing: it doesn't run the tool and it doesn't send a `user.custom_tool_result`. A loop on the Anthropic Python SDK therefore needs cases only for the other two values:

```python
match event.type:
    case "agent.custom_tool_use":
        match event.evaluated_permission:
            case "allow":
                run_and_reply(event)
            case "ask":
                confirm_then_maybe_run(event)
        # On deny, do nothing: the server answers the call itself.
```

The two helper functions are the developer's own.